**Q: How strict was the judge about dates in the Claude Cookbook RAG eval?**

It depended on whether the date detail was critical. The recorded evaluation in the July 2024 Claude Cookbook guide on retrieval augmented generation used Claude 3.5 Sonnet to judge generated answers against reference answers, and two verdicts show where it drew the line.

One answer said that Claude 3.5 Sonnet and tool use both became generally available on June 20, 2024. The reference gave two separate dates, with tool use on May 30, 2024, so the judge called this a critical factual error and marked it incorrect.

Another answer said Claude.ai and the Claude iOS app launched in Europe first and then Canada, without naming the months. The judge accepted it because the order of events was still right.